Developers deciding how to arrange the commands, agents, skills and hooks of a Claude Code plugin can find advanced organization patterns in Anthropic's `claude-plugins-official` repository on GitHub. The guidance ships with the plugin-dev plugin, as one of the reference documents of its plugin-structure skill, a skill about plugin architecture and directory layout. The document that holds these patterns is named `component-patterns.md`.